**Troubleshooting: Claude Code won't sign in to a Claude apps gateway**

The Claude apps gateway is the self-hosted service that authenticates Claude Code users against a corporate identity provider (IdP). When `/login` against a new gateway doesn't work, check these requirements in turn.

**Is each side on a recent enough version?** Claude Code v2.1.195 or later is required on the developer's machine and on the gateway server alike. Run `claude update` to get the latest release. Confirm the server's platform too: it runs only on the native Linux binary, macOS serves for local development, and Windows is unsupported as a server.

**What does the gateway's name resolve to?** Every address must be private. `/login` accepts RFC 1918 and link-local ranges, CGNAT `100.64.0.0/10`, IPv6 ULA `fc00::/7` and loopback. If the internal network uses public IPv4 blocks that the organization owns, declare those blocks so `/login` accepts a gateway inside them.

**Is a proxy in the path?** When `HTTPS_PROXY` or `HTTP_PROXY` applies to the gateway host, sign-in needs one of two things: a proxy whose own hostname resolves to private addresses, or the gateway host listed in `NO_PROXY` on developer machines. Look for lowercase `no_proxy` as well. Machines that set it need the gateway host added there too, or model requests still go through the proxy.

**Does the redirect URI match?** The OIDC web application registered in the IdP must use `https://claude-gateway.<your-domain>/oauth/callback` as its redirect URI, with the same host as `listen.public_url` in `gateway.yaml`. The hostname is chosen before registration for this reason. Compare the gateway's `client_id` and `client_secret` against the values noted when the application was created.